A Net Operating Loss Schedule in a financial model template is commonly found under NOL, Tax or DTA, and a Depreciation & Amortization Schedule under DA, D&A, Depreciation or PP&E. The Working Capital Schedule tends to be labelled WC or Working Capital, and the Debt Schedule Debt or Debt Schedule. Any given template may lack some of them. These naming conventions are listed for Claude in 3-statement-model, a skill in Anthropic's anthropics/financial-services repository.